Once a Claude Cowork task has gone the way you want, those standards can be kept for future runs. There are two options: capture the task as a new skill, or fold your feedback into an existing plugin skill. Sending this message asks Cowork to do so:

```
Make what we've done in this task so far into a skill, or edit the /write-query skill with my feedback.
```

Here `/write-query` is the Data plugin's SQL-writing skill, which like any plugin skill is meant to be customized.